Before a budget meeting, university department controller Farah wants a spreadsheet showing Claude spend for each cost code.

Her organization uses project tags (beta, Claude Enterprise plans), which label projects with such codes. Primary Owners, Owners, and custom roles with Analytics view and Billing view access can see the results:

1. Go to Organization settings > Usage > Spend by project.
2. Select the tag in the "Group by" menu.
3. Narrow the results with the "Period" and "Product" menus.
4. Click "Export CSV" to download them.

Data runs through the end of yesterday (UTC), so today's work isn't there yet. Farah may also see rows named "Private project." Private projects' names are shown that way on this page and in the CSV, while the Analytics dashboard, the Analytics API and the Compliance API still show their real names.